Dev maintains a Model Context Protocol (MCP) client used by freelancers and by a few large companies. One corporate customer wants sign-in to run through its own login system. Dev worries that supporting this means tearing out the OAuth authorization that the freelancers use today.

SEP-990, an MCP proposal created on 2025-06-04 with Final status, is designed to augment the existing OAuth profile. It provides an alternative for use under an enterprise identity provider (IdP), meaning the organization's login system. MCP clients can opt in to this profile when necessary.

For Dev, that means adding the SEP-990 profile as an alternative path for the corporate customer, alongside the existing OAuth profile. Before writing code, he should read the current MCP specification and its changelog, since SEP-990 preserves the design as accepted and does not reflect later protocol changes.